When the side panel in Claude holds an MCP App (an interactive interface shown beside the conversation on web and desktop), it opens by default at roughly half the width of the chat area. Users can resize it, shrinking it to about 320px. Along the top of the panel are icon buttons that take the user on to full screen or back to the conversation. Some organizations and conversations don't offer this panel.